Failures in the example tool of the Python MCP Server Implementation Guide (mcp-builder skill, `anthropics/skills`) come back as text because the tool catches every exception and returns a formatted message. A 404 becomes "resource not found", a 403 "permission denied", a 429 "rate limit exceeded", and an `httpx.TimeoutException` becomes "Error: Request timed out. Please try again." Any other `httpx.HTTPStatusError` yields a generic message containing the status code, while remaining exceptions are identified by `type(e).__name__`. The helper that makes these choices is `_handle_api_error`, invoked at the end of the tool's `try` block:

```python
    except Exception as e:
        return _handle_api_error(e)
```